A developer at a small agency built an automation script long ago by importing a programmatic entry point from Anthropic's terminal coding tool. After an upgrade the import no longer resolves, and he needs to know where the library went.

Claude Code 2.0.25 removed the legacy SDK entrypoint. The release told users to migrate to a separate package for future SDK updates:

```
@anthropic-ai/claude-agent-sdk
```

The name traces back to Claude Code 2.0.0, which announced that the Claude Code SDK was now the Claude Agent SDK. A script that still relies on the legacy entrypoint has nothing to load from 2.0.25 onward, so the fix is to move it to the new package. Anthropic linked a migration guide with the removal, at https://platform.claude.com/docs/en/agent-sdk/migration-guide.